**I figured the files Claude Tag creates during a long task just stay there until I come back. Is that safe to assume?**

It isn't. In Claude Tag, the Slack thread is durable, but the isolated workspace behind the thread is not. Files that exist only in that workspace don't survive idle recycling. What does survive is anything Claude has posted to the thread or pushed to a branch.

To preserve work in progress, reply in the thread with something like:

```text
Post the draft to the thread, or commit and push what you have, then keep going.
```

That message has Claude move the current work to one of the two places that last, the thread or a branch, and then continue with the task.